**The backlog discount in oncall-kit's weather routine**

The backlog discount is a judgment shown in the fictional weather-week example of Anthropic's anthropics/oncall-kit. It applies when a trailing-window metric remains high because an earlier spike is still draining through the window, while current-health signals are all green. The weather routine then sets a flag and caps its health label, the mood, at `partly_cloudy`:

```
backlog_discount_applied=true
```

Flipping this flag fires gate 6, a posting condition, and the routine posts with the trigger "elevated numbers are backlog, not live".